Because businesses themselves tell the AI agent how to help with customer problems, ASAPP needs a model that follows those directions, and this is why alignment matters to the company. Anthropic's case study credits Claude (version unspecified) with obeying business users' instructions and asking customers natural clarifying questions whenever more information is needed. The ASAPP product that companies instruct in this way is called GenerativeAgent.